**Q: Someone on my team swears the computer toolset in the Claude Messages API has a dedicated triple-click block. Does it, and what else is in there?**

Your teammate is right: `ComputerTripleClickToolUseBlock` exists. It is one of 17 variants of the union `ComputerToolUseBlock`. Every variant name follows the pattern of `ComputerKeyToolUseBlock`, with the action placed between `Computer` and `ToolUseBlock`.

Grouped by kind, the 17 actions are these:

- The keyboard actions are Key, HoldKey and Type.
- The pointer actions are CursorPosition, MouseMove, LeftMouseDown and LeftMouseUp.
- The click actions are LeftClick, LeftClickDrag, RightClick, MiddleClick, DoubleClick and TripleClick.
- The remaining actions are Scroll, Wait, Screenshot and Zoom.

The Zoom variant, for example, is named `ComputerZoomToolUseBlock`.